Claude Haiku 5.5 supports adaptive thinking, and adaptive thinking on this model works with the effort parameter. The feature is on by default. As a result, a response from Claude Haiku 5.5 can begin with thinking blocks, which hold the model's reasoning, ahead of the answer text. Anthropic lists this default among the changes that can break code written for Claude Haiku 4.5.